PDF support, Claude's ability to read the text and visuals of PDF files, is available for all models on the Claude API, Claude Platform on AWS, and Claude Models on Google Cloud (Anthropic managed). On these three platforms it works through both the Messages API and Managed Agents. None of them has a listed restriction on source type, meaning the way the PDF is supplied.